**What value goes in `--purpose` for a Cloud KMS key that Claude will use?**

Use `encryption`. Claude customer-managed encryption keys (CMEK) on Google Cloud KMS call for a symmetric encrypt/decrypt key, which gcloud creates like this:

```bash
gcloud kms keys create <your-key-name> \
  --project=<your-project-id> \
  --location=<region> \
  --keyring=<your-keyring-name> \
  --purpose=encryption \
  --protection-level=hsm \
  --labels=anthropic-org-<ORGANIZATION_UUID>=true
```

Here `<ORGANIZATION_UUID>` is your Anthropic organization ID in lowercase. If you later build a key in the Google Cloud console, the matching choices on the **Create key** page are **Purpose:** Symmetric encrypt/decrypt, **Algorithm:** Google symmetric key, and **Key material:** Generated key.